The Claude Message Batches API supports most of the features of the Messages API. Vision, tools and caching are among those that work inside a batch request. Support is broad but not total: a batch request can't set `stream`, for example. Each request in the batch is processed asynchronously at 50% of standard prices.